An organization using single sign-on with Claude or Claude Console may want people provisioned on their first login, with as little setup as possible. One mode does this for anyone assigned to the Anthropic app in the Identity Provider, and gives each newcomer the User role by default. It works for Team plans, Enterprise plans and Console organizations with SSO enabled, and nothing beyond picking it under User provisioning is required. The mode is labeled "Just-in-Time (JIT)."